**Q: `between_tools` thinking: I'm on C# SDK 12.54.0 and the type exists, yet it isn't among the thinking types in model capabilities. Bug?**

It isn't a bug, because the two additions shipped separately. The Anthropic C# SDK added the `between_tools` thinking type itself in version 12.51.0 (2026-09-28). The thinking types listed in model capabilities, which describe what a model supports, were extended later and in two steps:

- Version 12.54.0 (2026-10-07) added `disabled`.
- Version 12.58.0 (2026-10-15) added `between_tools`.

On 12.54.0 you therefore have the `between_tools` thinking type and you have `disabled` in model capabilities, but `between_tools` had not yet been added to that capabilities list. Upgrade to 12.58.0 or later to get both values in the model capabilities types.